Marek runs the same code-maintenance agent on his laptop and on a build server. Both use identical setup code, yet the server never reuses the cached prompt that his laptop session created.

His agent uses the Claude Agent SDK with the `claude_code` preset, which is the system prompt that the Claude Code CLI uses, plus his own instructions added through `append`. Matching preset and `append` text is not enough for a shared prompt cache entry. By default the preset embeds the auto memory location in the system prompt, ahead of the `append` text, so two sessions whose auto memory locations differ send different system prompts.

Marek can make the prompts match by setting `excludeDynamicSections: true` on the preset object in TypeScript (SDK v0.2.98 or later) or `"exclude_dynamic_sections": True` in Python (v0.1.58 or later). The moved text then arrives in a user message, where instructions carry marginally less weight.